**Meaning of `servers of another release are still running`**

`servers of another release are still running` reports that self-hosted Claude Managed Agents refused to run the database migration. The refusal left your database unchanged. To proceed, repeat the upgrade from the "Stop running work" step and make sure that every server stops. One timing detail matters: a server that didn't shut down cleanly counts as running for 20 seconds, so wait out that period before you retry.